**Q: I'm new to this. People keep telling me to "specialize" my agents. What does that mean, and why not give one agent everything?**

Specializing means using several agents, each with a focused toolset matched to its responsibilities, in place of one agent that holds dozens of tools. Anthropic's January 23, 2026 article "Building multi-agent systems: When and how to use them" names this as one case for multiple agents and says it can improve reliability.

The article describes three kinds. Tool set specialization narrows which tools each agent has. System prompt specialization gives each agent its own persona, constraints or instructions when these would conflict if combined. Domain expertise specialization lets each agent carry deep subject context that would overwhelm a generalist agent.